**Q: Can several agents split up one problem in Claude Managed Agents? And if so, do they share anything?**

They can, using multi-agent coordination. A coordinator agent receives the task and delegates to specialist agents. Each specialist runs in its own context window, while all of them work on the same shared file system. When the specialists report back, the coordinator synthesizes their findings into a single result. In an incident response setup, for example, the coordinator receives a monitoring alert, delegates to three specialists, and merges what they report into one incident summary. So the context windows are separate, the files are shared, and the coordinator produces the combined output.